Claude Code runtime errors, along with the commands for recovering from them, apply in the CLI, in the Desktop app and in cloud sessions. The reason is that these three surfaces all wrap the same Claude Code CLI. Wrapper and IDE errors are the exception, since the launching program prints them rather than Claude Code itself. Other issues specific to one surface have their own troubleshooting guidance on that surface's page.